**Scan and conflict errors on `POST /v1/organizations/plugins/{plugin_id}`**

The served-version change in the Claude Enterprise Plugins API can return these scan and conflict errors:

- `409 scan_pending` or `400 scan_failed`: content scanning is on and members cannot be served that version.
- `409` with no `error_code`: an upload to the plugin or another served-version change has not finished. Retry shortly.
- `409 skill_name_taken`: the plugin is in the library marketplace, and an organization skill now uses the name of a skill in that version. Pick a different version, upload one with the skill renamed, or remove the organization skill in claude.ai.